A browser that blocks popups or third-party cookies can stop the OAuth step that links claude.ai to QuickDesign's MCP server. According to the troubleshooting guide in the QuickDesign skill, users who hit this should permit popups for claude.ai, or repeat the setup from an Incognito window. The symptom that points to this likely cause is the message "Connector failed to authorize", shown while connecting QuickDesign through claude.ai's custom connector feature.